Anthropic's Credit Terms apply to credits purchased in the Claude Console for the Claude API, the playground and Claude Code. Purchased credits expire one year from the purchase date, and the expiration date can't be extended. All credit purchases are non-refundable. Credits that have expired appear in the Invoice history on the Console's Billing page.